**Shutting down an agent session without sending another message**

Cleanly ending an agent session depends on order. No `user.message` event should go to the session after the stop request. Archiving or deleting comes last, after the status reads `idle`, and applies to a session that nobody needs any longer. The stop request that starts this sequence is the `user.interrupt` event. These steps are for Claude Managed Agents sessions running through Claude Models on Google Cloud (Anthropic managed), the offering in which Anthropic operates the Claude API and Google Cloud controls access to it.